Checking that a stream was accumulated correctly requires an expected message to compare against. In the Anthropic SDK shared accumulator fixtures, described in anthropics/anthropic-sdk-php, tests assert a deep-subset relation: the expected message must be a deep subset of the message that the SDK actually built from the stream. The expected side, laid out in non-streaming shape, is stored per case in `<case>.json`.